**Three Operational Uses of the Zoom Probe SDK Compared**

Among the scenarios in the probe-sdk skill of the partner-built Zoom plugin, found in Anthropic's knowledge-work-plugins GitHub repository, three put diagnostic results from the Zoom Probe SDK to operational use. They differ in where the checks apply, what is done with the results and what the results serve.

| Scenario | Setting | What is done with results | What the results serve |
|---|---|---|---|
| Support/Triage Diagnostic Capture | Helpdesk workflows | The final diagnostic report is attached to the support ticket | Reducing reproduction time |
| Managed Device Certification | An approved browser/device matrix | The pass/fail score and feature support profile are persisted | Endpoint policy and rollout |
| Incident Response Validation | Affected geographies during outage or performance alerts | Local device failures are distinguished from Zoom/service-zone path issues | Routing of incident response |

Support capture centers on a single report. After the final diagnostic report is collected and attached to a ticket, it is compared against a known-good baseline for the relevant browser/OS cohort, meaning the group that shares that browser and operating system.

Certification is broader in scope. Its checks are automated and run across the matrix of approved browsers and devices, and the stored output guides endpoint policy and rollout.

Incident validation is triggered by an alert. Probe tests run from the affected geographies, and the goal is to tell whether the fault lies on a local device or on the Zoom/service-zone path. The response is then routed according to network and protocol-specific findings.